Zero executed tests earn NOT PROVEN rather than a pass when modernized code is checked against the legacy. If the toolchain cannot run on the machine, the suite is entered with `"executed": 0` along with a `note`. Environmental trouble does not excuse a failing test either: a sandbox limit or a missing tool still counts against the suite, with the reason given in its `note`. Claude Code's code-modernization plugin applies this in its `modernize-verify` command.